**I'm new to this. My session with the commerce-agents shopping agent went idle and says `requires_action`. Did something break?**

Nothing broke. When Anthropic's commerce-agents shopping agent runs on Managed Agents (beta), a `session.status_idle` event with `stop_reason: requires_action` means that a write is waiting for confirmation. The shopping agent's manifest sets writes to pause the session, so this is expected behavior. Your app should show its own confirmation UI and then reply with a `user.tool_confirmation` event. The event you will handle for ordinary conversation is simpler: `agent.message` carries the assistant's text, and your app renders it as chat.